**I've been assuming Enterprise Data Controls extends to whatever we send to Claude through our vendor's product once EFS is active. Correct?**

That assumption is wrong: Enterprise Data Controls doesn't cover requests that go through a vendor. Getting Enterprise Frontier Safeguards (EFS, in beta) by way of a software vendor's product also leaves two responsibilities with your company. First, you hold your own bucket and your own key. The vendor helps you set them up, but you are the holder. Second, each Safety Case is reviewed by your team. Decide who handles the bucket, the key and those reviews before you rely on EFS for the requests you send through the vendor.